How the actor came to be allowed to create, delete, rotate or update a Claude Code agent proxy credential can be recorded on the matching activity in `GET /v1/compliance/activities`, part of the Compliance API. The record is optional, so code that reads it has to handle its absence. A `ccr_agent_proxy_credential_rotated` event lacks it when the system rotated the secret automatically. A `ccr_agent_proxy_credential_created` event lacks it when the operation was system-initiated or the credential came from a provisioning link. The field in question is the `authorization_basis` object.